**Q: I've used `budget_tokens` for ages to set an exact thinking allowance. Can I carry that over to Claude Mythos 5.2?**

You can't. Manual extended thinking, where you set the token budget yourself, is rejected by Claude Mythos 5.2 and Claude Fable 5.2. Disabling thinking is rejected too. Each of these settings returns a 400 error:

```text
thinking: {type: "enabled", budget_tokens: N}
thinking: {type: "disabled"}
```

Both models use adaptive thinking, meaning the model itself determines when to think and how much. It is always on, exactly as it was on Claude Fable 5.1. The control left to you is the effort parameter, which sets how deeply the model thinks. Remove the budget from your requests and choose an effort level instead.